**The server instructions field under tool search**

Server instructions are a field that a Model Context Protocol (MCP) server provides, and they become more useful when Claude Code has tool search enabled, meaning tool definitions are deferred until needed. The instructions help Claude understand when to search for that server's tools, much as skills work. Clear, descriptive instructions cover three things: the category of tasks the tools handle, when Claude should search for them, and the server's key capabilities.